The "Address details" tab in the workbook from tres-export-3rd-party-contacts, a skill in the TRES Finance plugin for Claude Code, serves as a reference for prioritizing which addresses to label. It shows the detected network and each address's inflow and outflow transaction counts and USD volumes. The highest-volume counterparties appear at the top, and the network column helps narrow down which chain an address belongs to.